**Q: I'm setting up a rulebook from the Claude Code Migration Kit, and lots of my translated files will need the same types and helper functions. What does the template say about where those should live?**

It asks you to name a home module for each one. In section 4 of the kit's `RULEBOOK.md` template, every shared type and helper that the translations import gets an assigned home module, its canonical owner. The examples it gives are the value union, type-dispatch helpers and repr emulation. The template also states the consequence of skipping this step: "An unassigned shared type becomes N incompatible local copies." Without an agreed location, the translated files end up defining their own versions of the type, and those versions do not match.